Rule 3 in datapack-builder, the data pack skill of Anthropic's Investment Banking plugin, governs percentages, which it describes as rates and ratios. Words that trigger it are Margin, Growth, Rate, Percentage, Yield, Return, Utilization and Occupancy. Values of this kind use a percentage format with one decimal place:

```
0.0%
```

The intended display is 15.0%, and the rule explicitly rejects showing the same value as 0.15 in the Excel workbook.